**Review Checklist for a canvas-design Canvas**

This checklist tests an artwork against the canvas-creation instructions that Claude receives from canvas-design, a skill in Anthropic's anthropics/skills GitHub repository for posters, art and other static pieces.

**Format**
- The piece is one single page, unless the user asked for more pages.
- It is a highly visual, design-forward PDF or PNG.
- It aims at museum or magazine quality, with the design philosophy (the written aesthetic direction from the skill's first step) as its foundation.
- It generally relies on repeating patterns and perfect shapes.

**Layout**

The skill describes these requirements as non-negotiable for professional execution, and they hold regardless of text scale.
- Nothing falls off the page.
- No element overlaps another.
- Every element is contained within the canvas boundaries, with proper margins.
- Text, graphics and other visual elements all have breathing room and clear separation.

**Craft**

The target is human-crafted quality, as opposed to an AI-generated look.
- The work appears to have taken countless hours.
- It looks as though someone at the absolute top of their field labored over every detail.
- Composition, spacing, color choices and typography all show expert-level craftsmanship.
- Claude has double-checked that nothing overlaps and that the formatting is flawless.

**Delivery**
- The artwork is a single downloadable .pdf or .png file.
- The design philosophy that was used is supplied with it as a .md file.